Someone on a consumer plan like Claude Pro or Claude Free who wants to clear out an old chat, or retitle one, does not have to wait for a particular moment: either change can be made whenever the person likes. The options that do this are labeled "Delete" and "Rename," and Anthropic offers them in three places, namely claude.ai in a browser, Claude for Android and Claude for iOS.